**Questions and answers on the scope and tools of the Harness plugin for Claude**

*Which areas of work does the Harness plugin cover?*
Its Claude marketplace listing names four: CI/CD, GitOps, security and FinOps. CI/CD refers to continuous integration and continuous delivery or deployment of software, GitOps to running deployments from definitions stored in Git, and FinOps to the management of cloud spending. The listing claims "numerous resource types" across these areas without stating a number.

*How does a user work with those resource types?*
According to the listing, the work happens "all through conversation" with Claude.

*How many tools does the plugin provide?*
There are 11. In the order that the listing shows them, the first five are `harness_list`, `harness_get`, `harness_create`, `harness_update` and `harness_delete`. The remaining six are `harness_execute`, `harness_search`, `harness_diagnose`, `harness_describe`, `harness_status` and `harness_schema`.

*Is there a separately named tool for each area?*
None of the 11 tool names mentions CI/CD, GitOps, security or FinOps. Each name joins the prefix `harness_` to a single general word such as list, execute, diagnose or schema.

*Where is the plugin listed, and how does it describe itself?*
Harness appears among the plugins in the Claude marketplace, at claude.com/marketplace/plugins/harness. The line under its name there is "Build, Ship and Secure your apps on Harness Platform."